Tasks that once exceeded what Claude could do may be worth another attempt, and routine tasks might become cheaper if a more capable model matches earlier results at a reduced effort level (how hard the model is told to work). A few minutes spent rerunning regular tasks on different models can reveal this. The moment for these checks is the release of a new Claude model, and an updated version of a user's current model counts as one.